**Q: New hire can open our Google Cloud project but I'm unsure they're allowed to call Claude there. What exact permission should I look for?**

Look for `aiplatform.endpoints.predict`. The identity that makes calls to Claude Models on Google Cloud (Google managed) needs an IAM role that includes this permission. Agent Platform User (`roles/aiplatform.user`) is one role that does, and Google Cloud's "Enable partner models" page has more detail.

The role is only half of it, because that same identity also needs Google Cloud credentials. With the Anthropic SDK, the client uses Application Default Credentials, which your new hire might have to set up with `gcloud auth application-default login`. With cURL, they can get a token from `gcloud auth print-access-token` after running `gcloud auth login` or `gcloud init`.